Linux and macOS are the operating systems for a machine that hosts a Claude Code runner, the process you deploy to execute cloud sessions on your own infrastructure. Custom logic that you add to those sessions takes the form of executable files that run on the same machine. In self-hosted environments, a public beta feature for Team and Enterprise plans, those executables are called wrapper scripts and hooks.